**Our compromised MCP tunnel shows a Beta badge. Same procedure?**

*I opened the tunnel's page in Claude Enterprise to start the compromise response, and it says Beta. Do I go straight to archiving?*

Start with the separate response for a research preview tunnel. That response comes first when the tunnel's page matches any of these:

- It shows a **Beta** badge.
- It shows a **Beta token**.
- It has no **Connect tokens** section.

The standard compromise response, in which an Owner archives the tunnel and the engineer saves logs and stops the stack, comes after it. If the research preview steps are what sent you to the standard response, don't go back and repeat them.